Claude Opus 5.6 in fast mode is a Google Cloud offering. Through the Messages API, it is available on Claude Models on Google Cloud (Anthropic managed) and on Claude Models on Google Cloud (Google managed). Through Managed Agents, only the Anthropic managed platform has it. Fast mode is the same model under a faster inference configuration, billed at premium prices. The Claude API and the two Microsoft Foundry hosting options do not list Claude Opus 5.6 for it.